Buying more than one Claude Enterprise plan

Amara handles procurement for a holding company with three subsidiaries: a shipping line, an insurance broker and a software firm. One of them already uses Claude on an Enterprise plan, and the other two have asked for their own. A colleague at a small business told her that he simply opened a web page, named a new team and bought another plan, so she went looking for the same thing.

What her colleague described is how Claude Team plans work: multiple teams come from purchasing multiple Team plans, starting on the team creation page. Enterprise plans follow a different path. Customers interested in purchasing multiple Enterprise plans can reach out to Anthropic's Sales team, so Amara's next step is to contact Sales and explain that she wants additional Enterprise plans for the two remaining subsidiaries.